**Failed first install or failed upgrade on Helm?**

A failed upgrade of a Claude Enterprise MCP tunnel on Helm is retried in place by repeating the same `helm upgrade`, with the release left installed. A failed first install is cleared and the chart installed afresh. The evidence for that second case is a lone failed revision 1 in this output:

```bash
helm history mcp-tunnel -n mcp-tunnel
```

Only then run `helm uninstall mcp-tunnel -n mcp-tunnel`, which leaves the `mcp-tunnel` Secret in place. Swap in your install name if it differs. Release 3.0.0 is the floor for research preview tunnels.